**Read-only MCP tools such as find_available_rooms**

`find_available_rooms`, in an example room booking MCP server, lists the rooms available at a given time. It only reads data, yet it is a tool and not a resource (data a person attaches to a message). Claude can call a tool whenever a task needs fresh data, whereas an attached resource shows the data as it was when the message was sent. Rooms get booked all day, so Claude checks availability while it is booking. The general rule is that data Claude looks up during a task should be a tool.